If you expect to need quick responses in Claude Code, for live debugging for example, timing affects the bill. Running `/fast` as the session opens gives better cost efficiency than waiting until you are deep in a conversation. The reason is that first enabling fast mode bills the existing conversation as a cache write at fast mode rates, and this charge is at its lowest when the session has just begun.